`CreateBatchInference`, `ListBatchInferences`, `CancelBatchInference` and `DeleteBatchInference` are AWS IAM actions for batch processing on Claude Platform on AWS, all under the `aws-external-anthropic` service prefix. Each one unlocks a single route:

| Action | Route |
| --- | --- |
| `CreateBatchInference` | `POST /v1/messages/batches` |
| `ListBatchInferences` | `GET /v1/messages/batches` |
| `CancelBatchInference` | `POST /v1/messages/batches/{id}/cancel` |
| `DeleteBatchInference` | `DELETE /v1/messages/batches/{id}` |

In CloudTrail, all four appear as Data events, meaning high-volume data-plane operations.